The claude-desktop-buddy device, Anthropic's desk pet for Claude, can show a custom GIF character in place of an ASCII pet. Drag a character pack folder, which holds a manifest and GIFs, onto the drop target in the Claude desktop app's Hardware Buddy window. The app streams the folder over BLE (Bluetooth Low Energy), and the stick switches to GIF mode live. Settings → delete char reverts it to ASCII mode.